**Step-by-step analysis for counting objects with Claude**

Step-by-step analysis gives Claude a methodology to follow in place of a bare question about an image. For counting, a Claude API prompt can ask for one pass that numbers each object and a second pass that verifies the total by a different method:

```
Analyze this image of marbles and determine the exact count using this methodology:
1. Begin by identifying each unique marble one at a time. Assign each a number as you identify it.
2. Verify your result by counting with a different method. Start from the bottom-left corner and work row by row, from left to right.
What is the exact, verified number of marbles in this image?
```